Jonas wrote a small Claude Code skill that checks error logs for missing request IDs. It saves him a couple of minutes a week, and his manager asks whether that justifies wiring it into the review process for all twelve developers.

Delba de Oliveira, a member of the Claude Code team, addresses this in her article on verification loops. She writes that running verification on every PR is where it "stops being personal infrastructure and becomes team infrastructure." A check written down to save one person two minutes a week now saves everyone two minutes a week, on every change.

The mechanism is the same skills, rubrics and standards Jonas already uses, applied without depending on the author's diligence. Her condition is that the chain of skills should be solid first, since adjusting a PR-wide gate is visible to the whole team.